If you'd rather keep sensitive information out of a memory import into Claude, edit the request before sending it to your current AI service. Unedited, it asks for personal details such as name, location, job, family, and interests. It also asks for response instructions (tone, format, style, "always do X", "never do Y"), projects, goals, recurring topics, tools, languages, frameworks, preferences, corrections, and any other stored context. This customizable request is Anthropic's recommended export prompt for Claude's memory import flow.